**Where the digest comes from on a Helm install of the MCP tunnel stack**

A digest identifies one exact build of a container image. For the Claude Enterprise MCP tunnel stack on Helm, the digest that runs comes either from the chart or from your own values, and that distinction explains most of the rules about registries and custom images.

With plain copies in a private registry, the chart supplies the digests. The release is verified at the public addresses and then copied by digest using a digest-preserving tool such as `crane copy`. The values file lists the pull Secret under `imagePullSecrets` and overrides only `repository`:

```yaml
gateway:
  image:
    repository: registry.example.com/tunnel/gateway
tunnel:
  client:
    image:
      repository: registry.example.com/tunnel/client
```

Leaving everything else unset lets the chart's digests apply. Each upgrade needs the new images copied beforehand.

Images built for a forward proxy, meaning images with that proxy's CA added, are treated differently: their values set `digest` alongside `repository`. A pinned digest survives an upgrade, so the images must be rebuilt on the new release and pinned again before each one.

A change of the forward proxy's CA calls for two further builds. Ahead of the change, `forward-proxy-ca.crt` holds both the old and the new certificate; the images are built, the digests pinned, and the change applied. That file contains two CAs at no other time. Once the CA has changed, the images are built, pinned and applied again with the new certificate alone. Every such rebuild repeats only the five steps that add the CA to the images.